Three services each contribute a piece of the prompt for a tabletop-game rules assistant, and somewhere among them something changes between turns. Prompt caching, which reuses the unchanged start of a prompt, keeps missing. The developer has begun hashing every piece by hand to find the culprit.

Cache diagnostics, launched in beta on May 13, 2026, had the API do that comparison. Using it took two additions to a Messages request:

1. The `cache-diagnosis-2026-04-07` beta header, which had to be included.
2. `diagnostics.previous_message_id`, pointing to the previous turn.

The API then reported a `cache_miss_reason` explaining where the prompt cache prefix diverged from the previous turn. With that location in hand, the developer can go straight to the service that produces the changing part.